When a Claude for Government user works on a spreadsheet or a presentation in Claude Desktop, Claude can automatically load instructions for that kind of common document task as the work calls for them. Those instructions are skills that ship with the app. They are one of three kinds of skill that a user can have. The other two are skills bundled in plugins that administrators deliver, and skills that the user personally created or uploaded.